**Q: First day with Tribe AI's Brand Voice plugin. What order do I do things in?**

The README's quick start has five steps:

1. Install the plugin and open Claude Cowork.
2. Connect at least one platform. Notion is recommended because it federates across Google Drive, SharePoint, Slack and Jira.
3. Run `/brand-voice:discover-brand`, and Claude searches the connected knowledge bases for brand materials automatically.
4. Run `/brand-voice:generate-guidelines` to produce a durable set of guidelines from the discovery report.
5. Use `/brand-voice:enforce-voice` when creating sales emails, proposals, LinkedIn posts or anything customer-facing.

Users who prefer can point Claude at specific documents instead. Either way, the README says, it walks the user through the process.